Right after a release, every attempt by a bakery production-planning tool to renew customers' Claude credentials fails with `invalid_client`. The founder starts drafting an apology that asks each bakery to connect again.

No bakery has to do anything. On a Linked billing token refresh, part of the Claude Platform OAuth beta, a `4xx` other than `429` and `invalid_grant` revokes nothing, and the same refresh token can go back to `auth.claude.com` once the cause is fixed. `invalid_client` means the client assertion failed. That assertion is the JWT from the app's identity provider, issued for the app's **Expected audience**, that authenticates the app, and the team checks it against the required client assertion claims. Had the error been `invalid_request` or something similar, the fix would be to correct the request itself and then resend.